Converting a factory's old machine manual into one structured document takes about 200k tokens of output, far beyond the 64K max output of Claude Haiku 4.5. The developer currently loops with "continue" prompts and glues the parts together.

The Message Batches API allows up to 300k output tokens when the beta header `output-300k-2026-03-24` is sent. This beta applies to the Message Batches API, not to synchronous Messages API calls, and it covers these models:

- Claude Haiku 5.5
- Claude Opus 5.5, Claude Opus 5, Claude Opus 4.8, Claude Opus 4.7, Claude Opus 4.6
- Claude Sonnet 5.5, Claude Sonnet 5, Claude Sonnet 4.6

Claude Haiku 4.5 is absent from that list. The factory job therefore needs three things: a supported model such as Claude Haiku 5.5, submission through the Message Batches API, and the beta header.